**`$.fs.read` and `$.fs.write` size limit**

`$.fs.read` and `$.fs.write`, file methods of the mods API in Claude Code, are limited to 4 MiB for one file. On Claude Code v2.1.326 or later, a mod can read a larger file in parts by passing a second argument, in JavaScript or TypeScript:

```js
$.fs.read(path, { offset, length })
```

Both `offset` and `length` are measured in bytes. The part-by-part form applies to reading.